The severity line is the first line of the Details text on the `Claude Code Review` check run, the check that Code Review (Claude's managed GitHub pull request review service) posts on a pull request. It is an HTML comment holding the finding count for each severity level as JSON, and it lives in the check run's `output.text` field:

```text
<!-- code-review-severity: {"nit":1,"normal":2,"pre_existing":0} -->
```

Your own CI can read it to gate a merge or post a summary. A custom parser should look at the first line only, since later lines can include file names from the pull request.